**The `tool_use` stop reason in the Claude API**

A `stop_reason` of `tool_use` appears in a Claude API response when Claude has determined that a tool can help with the query and has constructed a tool use request. The application then has three jobs: extract the tool input, execute the tool client-side, and send the results back to Claude. The workflow is described this way in the evaluation set of the Claude Cookbook retrieval augmented generation guide, published July 2, 2024 and written for Claude 3-era models.